`mail.password` is the password for `mail.username`, the name that a self-hosted Claude Managed Agents server uses to sign in to its SMTP server. It has no default and is environment only, so it is set as `CMA_MAIL__PASSWORD` and not in the settings file. On Docker Compose, add it to `.env` in single quotes:

```text
CMA_MAIL__PASSWORD='your-password'
```